**Q: Okay, so I've just learned that Dispatch in Claude Cowork is gone. I'd like to hang on to my chats and memory from it, and honestly I'm not sure what I should be using instead. Where do I look?**

One Claude support article answers both questions: "What happened to Dispatch in Claude Cowork," at https://support.claude.com/en/articles/13947068. It explains how to keep your Dispatch memory and chats, and it tells former Dispatch users where to work next.

Read it if you want that material, because your memory and chats don't move unless you choose to move them. Dispatch, now retired, was the limited beta feature for messaging Claude from your phone and having it work on your computer.